**Decision guide: four setup questions for the Corporate Counsel Plugin**

Teams adopting the Corporate Counsel Plugin (`corporate-legal`) from Anthropic's claude-for-legal repository can settle these questions early.

**Is a research tool needed?** The skills run with or without one. The plugin's README still advises connecting a research tool (CourtListener) before anything else, since the citation guardrails depend on it. A team that goes without will see the `[verify]` tag on every cite, and a reviewer note above each deliverable will record that sources weren't verified. Connecting the tool moves verification work off the user's plate.

**What if the data room is on Intralinks or Datasite?** Neither is among the integrations that ship with the plugin. These and other virtual data room (VDR) connectors can be added to `.mcp.json`, the file in which MCP servers are configured, when partner URLs are available. Where an integration is missing, the plugin falls back to file output.

**Does the team need Luminance or Kira?** It does not, because AI tool handoff to either product is optional. The choice is read from the practice profile, the user's configuration file at `~/.claude/plugins/config/claude-for-legal/corporate-legal/CLAUDE.md`. If that file says no tool, the direct skill handles all extraction.

**Should a task go to a command or an agent?** A command, such as `/corporate-legal:tabular-review`, runs when the user invokes it and suits the time spent working a matter. An agent, such as dataroom-watcher, runs on a schedule and covers what changes while the user isn't looking.